An energy utility processes hundreds of equipment inspection reports in batches, using approved extraction agents. The developer already set `subagents.inline_agents` to `{"type": "disabled"}` and believes the lead agent is now limited to the approved workers. The agent also has dynamic workflows on for the big batches, and that is the gap.

In Claude Managed Agents (beta), an agent of the `multiagent_20261001` type has `inline_agents`, the setting that lets it delegate to agents it defines itself. When dynamic workflows are enabled (workflow runs handle many-piece jobs), blocking self-defined agents takes three settings:

1. `subagents.inline_agents` set to `{"type": "disabled"}`.
2. `inline_agents` under `workflows` set to `{"type": "disabled"}` as well.
3. The approved workers listed in `workflows.predefined_agents`.

Because `workflows` is enabled by default on this type, steps 2 and 3 matter unless the developer has set `workflows: {"type": "disabled"}`.